The standalone Claude Science app's chats, projects, and artifacts can be copied over to Claude, and the user chooses which ones. An admin may need to turn this on first. Copying leaves the originals where they are, as Anthropic explained in its December 2, 2026 changelog entry on moving Claude Science (beta) into Claude.